**Q: Help me trace this. My array is user, assistant, tool results, reminder, assistant, tool results, then two more system messages. All three system messages have `clear_at: "next_user_message"`. What reaches the model, and where do I cache?**

Those are turn-scoped system messages, a Claude Messages API beta that needs the `mid-conversation-system-clear-at-2026-08-21` header. Counting from zero, the reminder at `messages[3]` is cleared, because the tool results at `messages[5]` form a later user message. The model no longer receives its text. The messages at `messages[6]` and `messages[7]` have no user message after them, so both reach the model, in order.

The cache breakpoint goes on the last `tool_result` block of `messages[5]`:

```json
{
  "type": "tool_result",
  "tool_use_id": "toolu_03",
  "content": "...",
  "cache_control": { "type": "ephemeral" }
}
```